Late on a Friday, Tomás finishes a fix to the Model Context Protocol (MCP) extension that he helps maintain. His name is in the repository's `MAINTAINERS.md`, so he wonders whether his own sign-off is enough to merge the pull request.

It is not. SEP-3392 (Extension Lifecycle, created 2026-09-25) defines "Extension Maintainer approval" as a pull request approved by at least one Extension Maintainer who is not its author. An Extension Maintainer is a repository maintainer listed in `MAINTAINERS.md`. Since Tomás wrote the change, a different person from that list has to approve it.

SEP-3392 also says that Extension Maintainers SHOULD coordinate changes through the Working Group or Interest Group associated with the extension and follow that group's decision-making process. Tomás should therefore bring the change to the group as well as requesting the review.